Automatic tool execution loops are available to C# developers on the Claude API through a beta helper, `BetaToolRunner`. Its name starts with `BetaTool`, which makes the beta messages namespace a tempting place to search, yet Anthropic's official C# SDK files it with the other beta helper utilities. The namespace to import for the runner is `Anthropic.Helpers.Beta`.

```csharp
using Anthropic.Models.Beta.Messages; // beta-endpoint types
using Anthropic.Helpers.Beta;         // BetaToolRunner
```